Before every terminal command, a developer on a recipe-scaling app runs his option values through a JSON validator, since one forgotten quotation mark around a key used to break his hand-written request bodies.

For Anthropic's `ant` CLI he can drop that step. A flag for a structured field accepts either strict JSON or relaxed YAML, in which keys need no quotes. A scalar field, such as the name, maps directly to its flag and takes a plain value. These two commands for Claude Managed Agents (beta) describe the same agent:

```sh
ant beta:agents create --name "My Agent" --model '{id: claude-sonnet-5-6}'
ant beta:agents create --name "My Agent" --model '{"id": "claude-sonnet-5-6"}'
```

The first uses relaxed YAML for `--model`, and the second uses strict JSON. He can paste existing JSON unchanged and type new values in the shorter style.